A small studio is adding a live activity feed to its podcast show-notes tool, so editors can watch the agent work from the first step. The first draft of the code starts the job, does some bookkeeping, and only afterwards begins listening for updates.

With Claude Managed Agents the order should be reversed. Each run is a session, the session reports its activity on an event stream, and the kickoff is the event that sets the agent working: `user.define_outcome` with a rubric for a single deliverable, or `user.message` for conversational work. Runtime code should open the stream before it sends that kickoff, so the listener is already in place when work begins:

1. Create the session with `sessions.create()`.
2. Open the session's event stream.
3. Send the kickoff, here `user.define_outcome`, since the show notes are one deliverable.
4. Read events in a loop and feed them to the editors' view.